Passing Anthropic's check on a Google Cloud KMS key depends on three details of one label: its name contains your Anthropic organization ID, that ID is in lowercase, and the value is `true`. If any of these is off, the key fails verification as a customer-managed encryption key (CMEK) for Claude. Written out, the required pair looks like this:

```text
anthropic-org-<ORGANIZATION_UUID>=true
```

Here `<ORGANIZATION_UUID>` stands for the organization's UUID with the `org_` prefix left off. This pair is called the organization label.